**New admin here. What's a "Bundle" in Claude Tag?**

A Claude Tag Bundle is a named set of access. Connectors and repositories are examples of what it can contain. Bundles get attached to places such as Slack channels and workspaces, and those channel and workspace attachments are called the Bundle's targets.

For an admin, the practical question is usually where a given Bundle has ended up. The Claude Tag API, which is in beta and limited to Claude Enterprise organizations, answers that by showing where each Bundle is attached. If one Bundle carries a repository you care about, list that Bundle's targets to see the channels and workspaces it is attached to.